**Q: Skimming the tool names in the Webflow plugin for Claude, it looks like nearly everything starts with `data_`. Is that so, and how many tools are there?**

That's right. The Webflow plugin for Claude lists 24 tools, and 21 of them carry the `data_` prefix, for example `data_cms_tool` and `data_pages_tool`. Three tools do not have the prefix:

- `ask_webflow_ai`
- `asset_tool`
- `designer_tool`

Two names are easy to confuse. `asset_tool` has no prefix and is singular, while `data_assets_tool` has the prefix and is plural, and the two appear as separate entries among the 24. The plugin uses Webflow MCP to connect Claude directly to Webflow, a visual platform for building and running professional websites.